# Before and after: rewrites that a Claude API wrapper library should not make

Claude's preserved thinking binds each `thinking` block to the conversation before it. When a library or proxy alters a request in transit, it edits that conversation in a way its users can neither see nor repair.

**Disabling tools.** Before: the wrapper deletes `tools` when the caller wants a plain answer. After: `tools` stays in the request, and the wrapper adds:

```json
{"tool_choice": {"type": "none"}}
```

**Normalizing system messages.** Before: a mid-conversation message with `role: "system"` is hoisted into the top-level `system` field. That move invalidates every thinking block in the conversation. After: the message stays at the position the caller chose.

**Validating options.** Before: a strict schema rejects keys it does not know, which prevents callers from selecting `"drop_block"`. After: `thinking.block_binding` passes through unchanged. The one documented name inside it is `prefix_mismatch_behavior`, with the values `"error"` and `"drop_block"` (other `thinking` settings omitted):

```json
{"thinking": {"block_binding": {"prefix_mismatch_behavior": "drop_block"}}}
```

**Filtering headers.** Before: only an allowlist of betas is sent. After: the caller's `anthropic-beta` values, such as `thinking-binding-controls-2026-08-01`, are forwarded as given.

**Trimming responses.** Before: the wrapper returns content only. After: it also returns `input_transformations`, the field that reports dropped thinking.

**Recovering from errors.** Before: the wrapper catches the preserved-thinking 400, strips thinking and retries silently. After: the 400 is not hidden, and any code that performs this recovery for the caller writes a log entry saying so.